When a trial keeps intended or residual specimens past its completion, the protocol is expected to set out how participants consent and which choices they have about later use of their specimens, images, and audio or video recordings. That instruction comes from Section 10.1.4 (Future Use of Stored Specimens and Data) of FDA-Clinical-Protocol-Template.md, the FDA/NIH template shipped with the clinical-trial-protocol skill in Anthropic's anthropics/healthcare repository.